Midway through designing a fitness-class app on Zoom, product manager Giulia asks her developer a question: once the live feed is running, can the app send Zoom any further instructions, or does it only listen until the class ends?

The RTMS lifecycle guide in the Zoom plugin for Claude shows that it can. RTMS is Zoom's flow for streaming live media from a meeting, webinar or Video SDK session to a server. Besides receiving media and answering heartbeats, the client has a set of optional control-plane actions, meaning messages that manage the stream instead of carrying media. The guide names three that can be used during the stream: `EVENT_SUBSCRIPTION`, `VIDEO_SUBSCRIPTION_REQ` and `STREAM_CLOSE_REQ`. All three are optional. In the lifecycle they come after media delivery and heartbeats begin and before the `.rtms_stopped` event that ends the stream.